**Keeping authentication settings out of application code**

A customer-support summarizer on EKS has a setup function that reads five IDs and paths from the environment and passes each one to the Claude API client. The developer would like those details to live in the deployment alone.

They can. The Anthropic SDK picks up Workload Identity Federation settings from environment variables automatically. Workload Identity Federation exchanges the pod's projected service-account token for Claude API access, and the Pod spec can define everything the exchange uses:

```yaml
env:
  - name: ANTHROPIC_IDENTITY_TOKEN_FILE
    value: /var/run/secrets/anthropic.com/token
  - name: ANTHROPIC_FEDERATION_RULE_ID
    value: fdrl_...
  - name: ANTHROPIC_ORGANIZATION_ID
    value: 00000000-0000-0000-0000-000000000000
  - name: ANTHROPIC_SERVICE_ACCOUNT_ID
    value: svac_...
  - name: ANTHROPIC_WORKSPACE_ID
    value: wrkspc_...
```

Once those five variables are set, the client needs no arguments. In Python, the setup function shrinks to this:

```python
import anthropic

client = anthropic.Anthropic()
```